Scribd, Inc. uses Claude, Anthropic's AI model, to generate high-quality metadata for millions of documents that users have uploaded. Metadata here means information attached to a document, such as its title, description or category. According to Anthropic's case study, the work improves content discoverability and drives user engagement across the company's global platforms.